**A coworker mentioned a free limit reset in Claude's 2026 holiday offer. I'd love to save mine for New Year's week. Can I, and does everybody get one?**

You can't save it that long. The one limit reset in the Holiday 2026 usage promotion must be used by December 24, 2026 at 11:59pm PT, and it expires if unused. It isn't for everybody either. Only plans that started, and seats that were added, before December 21, 2026 at 10am PT get it, and HIPAA-enabled organizations don't. Plan changes also matter. Moving to a smaller plan means you can't use the reset, and you may lose it by moving to or from a Team plan, or by letting your plan end and buying it again.